**Q: I want my UI to show a computer use call's arguments filling in bit by bit as they stream. How many deltas should I expect per call?**

Expect one. When you stream a Claude Messages API response that uses `computer_toolset_20260801` or `browser_toolset_20260801`, each member call's `input` is delivered as a single, complete `input_json_delta`. Your UI gets the arguments all at once and has no partial fragments to animate.

The `fine-grained-tool-streaming-2025-05-14` beta header won't change this. It isn't supported with these client toolsets, and the API rejects such a request with an `invalid_request_error`. If a shared client adds that header by default, remove it from any request that declares either toolset.